**Where a fresh subagent's context comes from (Claude Agent SDK)**

Instructions reach a subagent from two prompts: the system prompt in `AgentDefinition.prompt` and the text given to the Agent tool. Project guidance arrives through the project CLAUDE.md, loaded via `settingSources`; an agent with `omitClaudeMd` set begins without it. Tool definitions come from the parent, or are just those named in `tools`, with filtering applied for background runs. Extended thinking configuration is taken from the main session. This combination describes a non-fork subagent, meaning any subagent that does not inherit the parent conversation.